A customer success manager's calendar is crowded with team standups, check-ins with his boss and a handful of client calls. He wants preparation notes for the client calls only.

With a calendar connected, the Common Room plugin's weekly-prep-brief skill tells Claude to use the `~~calendar` connector to fetch all meetings scheduled in the next 7 days, or in a range that the user specifies. Claude then keeps only external meetings, meaning those with attendees from outside the organization. It discards internal-only meetings, one-on-ones with colleagues and recurring internal syncs, since the brief covers external calls.

For each external meeting that remains, the skill has Claude note the company, the date and time, and the external attendees' names and emails. If he wants a different span of days, he can state that range in his request.